Reading chats through Claude's Compliance API requires `read:compliance_user_data`, a scope found on Compliance Access Keys. An organization admin who tries such a call with a Console Admin API key, the kind created in the Claude Console, is refused. The Compliance API scopes of that key type extend at most to the Activity Feed and to Safety Cases and Safety Notices. For an endpoint that needs anything else, the response is 403 Forbidden.